Ingrid, a DevOps engineer, is preparing a colleague's container image for listing as a Model Context Protocol (MCP) server. She added the server's name to the project README, as she had seen done for a Python package, and wonders whether that establishes ownership of the image.

For Docker/OCI images, the MCP Registry (currently in preview) looks somewhere else. It checks for an annotation called `io.modelcontextprotocol.server.name`, and the annotation's value must match the server name in `server.json`, the file that describes the server. One way to set it is a `LABEL` instruction in the Dockerfile:

```dockerfile
LABEL io.modelcontextprotocol.server.name="io.github.username/kubernetes-manager-mcp"
```

That line pairs with `"name": "io.github.username/kubernetes-manager-mcp"` in `server.json`. Ingrid adds the label with her colleague's actual server name, confirms that both strings are the same, and rebuilds the image so it carries the annotation.